**Why Claude may push a fix without being asked**

A failed check, a reviewer's comment, a merge, or a closed pull request can each set Claude working again in Cowork, and new changes may be pushed with no prompt when the thread's permission mode allows that. The cause is that a project thread keeps following any pull request it opened. This happens only while Claude Desktop is open, and only in organizations that run Claude Desktop with their own model provider, have the project coordinator on (which gives projects their threads), and have set up the GitHub connector.